`ZoomVideo.createClient()` is a static method of the Zoom Video SDK for Web that creates or returns the singleton `VideoClient`, the single client instance under the `ZoomVideo` module. Its counterpart, `ZoomVideo.destroyClient()`, destroys the client instance and returns `Promise<void>`. The module also carries `ZoomVideo.VERSION`, a string holding the SDK version. All three are listed in the API reference of the partner-built Zoom plugin for Claude.

```typescript
const client = ZoomVideo.createClient(); // VideoClient (singleton)
const version: string = ZoomVideo.VERSION;
await ZoomVideo.destroyClient();         // Promise<void>
```